**Don't lowercase, split, or truncate the account identifier**

Normalizing text to lowercase, splitting on a delimiter, or cutting a value to fit a short database column would each mishandle the identifier that an app receives from the beta sign-in with Claude feature. The string is case-sensitive, may be as long as 255 ASCII characters, and isn't supposed to be parsed. Keep it whole and compare it exactly. These handling rules apply to the ID token's `sub` claim.